The three adoption gates are the criteria for the joint confirm, the final run that tests model, prompt and effort together in a cost-reduction search for a Claude-powered app. The quality band requires a score within a named band of the incumbent configuration. The cost margin requires being strictly cheaper beyond a registered margin. The mechanism gate requires the predicted cause of the saving to appear in the measurements. All are registered before the run fires, and the confirm uses held-out cases if any exist.